**Tracy AI Interviewer: An Overview**

Tracy AI Interviewer is an AI interviewer made by Qode and offered as a plugin in the Claude marketplace, where its listing sits at claude.com/marketplace/plugins/tracy-at-qode. The plugin sets up one-to-one AI interviews by video and audio. Each of these interviews is run as a natural two-way conversation between Tracy and a single participant. The person who sets up an interview is called the host, and the people who are interviewed are the participants.

Qode's listing names two groups of uses. The first is employment-related: hiring, recruiting and candidate screening. The second is research: user research and customer interviews.

Results are available to the host on request at any time. For every participant, the host can see whether that person completed the interview. The host can also read a summary of the participant's answers, set against the fields the host chose. A field, in this plugin, is an item that each result should report.

The listing draws a firm line around what those results are. It states that Tracy AI Interviewer "does not score, rank or reject people, and never makes a decision about a participant." Its next sentence reads, "A person decides." Hosts are told to review every result themselves before acting on it. In a candidate screening, then, Tracy conducts the conversation and supplies the summary, while the choice about the candidate stays with a person.